**Q: Since it's all one tunnel, I was going to clone the whole deployment folder, token included, onto the new Docker Compose box. Any reason not to? (Claude Enterprise MCP tunnel.)**

Leave the token behind. An added host takes exactly these items from the first host: `docker-compose.yaml`, the `config/` directory, `data/tls.crt` and `data/tls.key`. Its `.env` values also come from the first host's file.

The connect token is the part that is specific to the new host. Ask an Owner or Primary Owner for a connect token named for that host, and store it in `data/connect-token` in the deployment directory, with mode `0400` and owner and group `65532`. Give the two TLS files owner `65532` and mode `0600`, and delete any transfer copy of them.